**`mcp_servers` entries at agent creation**

Each item in `mcp_servers` defines one connection from a Claude Managed Agents (beta) agent to a remote Model Context Protocol server. The array is passed when the agent is created. Java and PHP spell it `mcpServers`, C# `McpServers`, and Go `MCPServers`. All three fields are required:

| Field | Rule |
| --- | --- |
| `type` | Must be `"url"` |
| `name` | Unique within the agent, 1–255 characters |
| `url` | Remote server endpoint, up to 2,048 characters |

Amazon Bedrock uses AgentCore Gateways in place of server URLs.